An auction house drafts catalogue descriptions with Claude. Its engineer wants to store the report tooling beside the eval, the inputs, runner and grader that `/claude-api build-eval` produced. She is wary of size and unsure which files the richer report needs.

The claude-api skill has two report builders. The full viewer is `build-report.mjs` together with its `lib/` directory, about 1 MB in total. The lite builder is the single file `build-report-lite.mjs`, at 15 KB. Bundling the full viewer means copying both parts, `{build-report.mjs,lib/}`, into the committed eval directory.

One condition applies: the full viewer can be bundled only when it is on disk. She looks for `build-report.mjs` in `<base directory>/shared/evals/report`, where `<base directory>` is the path shown when the skill loads. If it is absent, she copies the lite builder, which has no dependencies and still makes the eval self-contained.